**We have past queue numbers we'd like to get into Zoom Workforce Management. What's the call for uploading them, and how do I look up the import afterward?**

Two endpoints under the Imports tag handle this, as listed in the Workforce Management reference of the Zoom plugin in Anthropic's knowledge-work-plugins repository:

```
POST /workforce-management/imports/historical-queue-metrics
GET  /workforce-management/imports/{importId}/historical-queue-metrics
```

The POST request uploads historical queue metrics, and its operation ID is `Uploadhistoricalqueuemetrics`. The GET request retrieves the metadata of a historical queue metrics import, identified by `importId` in the path. Its operation ID is `Viewhistoricalqueuemetricimoprtmeta`. Note the transposed letters in "imoprt": the reference spells the ID that way, so a search for the correctly spelled word will miss it.